`refuse` for Claude Desktop's `sshHostSandboxUnavailable` key, which stops SSH Code sessions on hosts where the policy's sandbox can't start, depends on where the value came from. Once a device moves to an admin console organization, a `refuse` from the device's profile doesn't apply, and neither does one from that profile's bootstrap server. This is one of the cases in which sessions still run although `refuse` was set.